**CMEK coverage and data already in a workspace**

CMEK (customer-managed encryption key) attachment on Claude Platform does not move a workspace's existing data under the customer's key. Whatever the workspace already holds stays under Anthropic's key. For this reason, the ideal workspace for the Admin API attach call is a new one. There is also a firm requirement alongside that recommendation: the workspace has to be one that retains data. Since attaching a key can't be undone, the choice of workspace is permanent.